**Downloading the Claude Desktop configuration without losing the last copy**

To refresh a local copy of the Claude Desktop configuration safely, download into a temporary file and move it into place only if the request succeeds:

```bash
curl -sS --fail-with-body https://api.anthropic.com/v1/organizations/desktop_config \
  -H "x-api-key: $ANTHROPIC_ADMIN_KEY" \
  -H "anthropic-version: 2023-06-01" \
  -o desktop-config.json.tmp \
  && mv desktop-config.json.tmp desktop-config.json
```

Should an error occur, `desktop-config.json` keeps its earlier contents and the message can be read in `desktop-config.json.tmp`. The request is a GET to the Admin API's `desktop_config` endpoint, authenticated with the key held in `ANTHROPIC_ADMIN_KEY`.